**Q: How long does ZDR approval take for a customer of ours, and can we submit the form on their behalf?**

A: The customer submits it, and Anthropic's review of each application can take several weeks. On Claude Platform, this route is for vendors that Anthropic has told their customers ("end customers") must apply directly to Anthropic for zero data retention (ZDR) on Covered Models. Your part is to send each end customer an enrollment link. From that link, the end customer applies in the Verification Portal at portal.anthropic.com. If Anthropic hasn't told you that your customers apply directly, this route isn't the one meant for you.